Subscribers to any paid Claude plan can have clicks, typing and form entry done for them on a site where they are already signed in. The tool for this is a Google Chrome extension from Anthropic called Claude in Chrome. It first reads the page, and the choice of what happens next stays with the person using it.